Doing a last pass before a client meeting, a team assistant finds a typed arrow between two boxes, a leftover label in square brackets on slide nine, and an empty spot where the company's mark belongs.

All three are entries in the Common Failures table of the pitch-deck skill, from the Pitch Agent plugin in Anthropic's financial-services GitHub repository. Text arrows such as → and ⟹ should be replaced with PowerPoint shape objects; the arrow patterns are in the skill's `reference/xml-reference.md` file. Remaining `[brackets]` are handled by searching for and replacing all placeholders. A missing logo should be taken from the task files, and if none was provided, the skill has Claude flag it to the user. The wording it gives for that flag is "[LOGO NOT PROVIDED - please supply company logo]".